The Zoom Scribe API, which turns audio files into transcripts, authenticates callers with a Build-platform JWT (JSON Web Token) sent as a bearer token. This is documented in the Scribe skill of the partner-built Zoom plugin for Claude, kept in the anthropics/knowledge-work-plugins repository on GitHub. The token has three stated properties: it is signed with the `HS256` algorithm, its issuer claim holds the Build-platform credential identifier used by the Scribe API, and its expiration should be kept to one hour or less.